Thirty days of data retention can be required because of the model that gives advice in a request. With Claude Platform's advisor tool (beta), an executor model asks an advisor model for a plan or course correction, and some advisors carry this condition. The exception is an organization that qualifies to use those models with zero data retention. Models under this rule are called Covered Models, and Claude Opus 5.6 is one of them.